Marta runs a small team that builds an internal help desk assistant on Azure. She has rewritten its prompt many times, and it still can't do much more than answer from what she typed into it. She wants to see how to give it the ability to act.

An on-demand webinar on claude.com, "Claude in Microsoft Foundry: Tool Integrations in Practice", addresses this limit. Its premise is that "a single well-crafted prompt only gets an agent so far." The session shows how to take agents further with the tool integrations available for Claude in Microsoft Foundry hosted on Azure. It builds workflows from scratch and covers the setup choices that matter most, including how to get them right from the start. Because it is on demand, Marta can watch it when her schedule allows.